**Q: Got a concrete case where pairing two Claude models lost to just running the stronger one?**

Yes, on Chartography, a chart-reading benchmark that Anthropic ran on Claude Managed Agents. On August 30, 2026, Claude Opus 5 at low effort did the work as executor and could consult Claude Fable 5.1 as its advisor. Its two runs scored 63.0 and 67.0, a mean of 65.0, at $0.47 USD a chart.

Claude Fable 5.1 alone at `medium` effort scored 67.5. The pairing matched that within run-to-run noise while costing about 1.8 times as much per task. The advisor was consulted on 88% of tasks, which explains the bill: when a consult fires on most tasks, running the stronger model directly is cheaper.